Entity Management, class 3004 of the Open Cybersecurity Schema Framework (OCSF) 1.6.0, reports an operation on a managed entity. It is the class for the Anthropic Compliance API's `org_security_control_attestation_updated` Security posture activity, where the entity is the organization's attestation for a security control. Four values are constant: the class, category `3` (Identity & Access Management), entity type ID `99` (Other) and the entity type label.

```json
{
  "class_uid": 3004,
  "category_uid": 3,
  "entity": {
    "type_id": 99,
    "type": "Security control attestation"
  }
}
```